# Worked example: combining Cowork's checkboxes with a device key

An organization on a Team plan exports Cowork events to its OpenTelemetry collector. (Monitoring is also available on Enterprise.) Its Owner opens **Content capture** and selects **User prompts** and **Tool inputs**. One laptop has the `otlpContentCapture` managed configuration key, listing only `toolDetails`. What does a Cowork session running on that laptop send?

**Step 1: read the selection.** **User prompts** corresponds to the key category `userPrompts`, and selecting it also selects **Claude's responses** (`assistantResponses`, model response text). That second box stays selected even if **User prompts** is cleared after saving. **Tool inputs** corresponds to `toolDetails`, which covers content such as the arguments a tool was called with.

**Step 2: find which settings apply.** A session on the user's computer follows both the checkboxes and the key. Had this been a third-party deployment, only the key would count.

**Step 3: combine.** With both set, events carry only what both include:

| Category | Checkboxes | Key | Sent |
| - | - | - | - |
| `userPrompts` | Yes | No | No |
| `assistantResponses` | Yes | No | No |
| `toolDetails` | Yes | Yes | Yes |

The session sends tool inputs and no prompt text. If just one of the two settings had been set, events would carry what that one includes.

The overlap rule cuts the other way too. Had the Owner left **Tool inputs** clear, the laptop's sessions would carry less than they did before the save, so a selection should include each category that devices list. The exception is `toolContent`: it has no checkbox, so any saved selection leaves it out.